**A report that leaves out part of the spend**

Rafael is a finance controller at a company that runs some of its Claude API traffic on Priority Tier. His team's script totals every cost record Anthropic's API returns, follows every page and converts amounts to dollars correctly, yet the total is lower than he knows the company's spending to be. The gap comes from the scope of the Usage & Cost Admin API. Priority Tier costs use a different billing model and do not appear in its cost endpoints, such as `cost_report`. Changing the date range or the `group_by[]` parameter will not bring them in. The Cost API still suits his reports on other costs, with breakdowns by workspace and description. Rafael labels the generated report as excluding Priority Tier and accounts for those costs separately.